**What decides whether a tool result is `agent.tool_result` or `user.tool_result` on Bedrock? And can I post one myself?**

It depends on who ran or ended the call. In Managed Agents on Amazon Bedrock (beta Claude API), `agent.tool_result` reports a call that the service ran or ended itself. A memory tool call is one example, and a built-in tool call that was interrupted or denied is another.

A call that goes to the sandbox normally gets `user.tool_result` instead. That holds even when the sandbox does not start or stops answering, so a sandbox failure does not normally move the result to the `agent.` type.

You cannot post either one. Despite the `user.` prefix on one of them, clients cannot send `user.tool_result` or `agent.tool_result` here.